**The `Anthropic\Foundry` namespace**

`Anthropic\Foundry` contains the client through which the Anthropic PHP SDK supports Microsoft Foundry, `Anthropic\Foundry\Client`. An instance comes from the static method `::withCredentials()`. The call below shows the shape only, with the arguments left as a comment:

```php
use Anthropic\Foundry\Client;

$client = Client::withCredentials(/* your Foundry credentials */);
```

A separate Microsoft Foundry setup guide has the detailed steps and code examples.